**Q: If my p99 limit is exceeded halfway through a stepped load test in the MCP Inspector, does it keep hammering the server with the higher levels?**

By default, yes. Thresholds such as `--load-max-p99` are judged stage by stage in a stepped run, and the message names the first stage that breached. Every stage still runs, and the run exits `10` if any of them breached.

To end the run at the first breaching stage, add `--load-stop-on-breach`. The flag needs a threshold, and the summary then has `stoppedEarly.reason` set to `threshold_breached`:

```bash
mcp-inspector --cli <server> --method tools/call --tool-name search \
  --tool-arg query=mcp --load --load-steps 10,25,50,100 \
  --load-max-p99 250 --load-stop-on-breach
```

With or without that flag, any early stop ends the whole run, not just the current stage.